**The automatic copy ran on my laptop a while ago and my slide decks never came over. Since it only runs once, are they left behind for good?**

Not necessarily. Starting with version 7.37095.0, the automatic copy in Claude Desktop on third-party (3P) includes the designs and slide decks that you made under an earlier third-party configuration. On a computer where the copy has already run, the app brings them on its first start on 7.37095.0 or later, as long as the automatic copy is still turned on.

Look for them under **Artifacts**. They appear there if your administrator has turned on Design and Slides, so check that setting with your administrator if you've updated and still see none.